**Setting up a JWT bearer exchange on self-hosted Claude Managed Agents. Which fields are mandatory, and how do I request two scopes?**

An exchange trades the callback's signed assertion for a model gateway token under `inference.credentials.supplier: oauth_exchange`. It requires two settings: `inference.credentials.exchange.token_url`, the OAuth token endpoint, and `inference.credentials.exchange.grant_type`, the `grant_type` that the server sends. Neither has a default.

Scopes are optional. Put them in `inference.credentials.exchange.scope`, separated by spaces.

```yaml
inference:
  credentials:
    exchange:
      token_url: "https://idp.example.com/oauth/token"
      grant_type: "urn:ietf:params:oauth:grant-type:jwt-bearer"
      scope: "models.invoke models.read"
```

The URL and scope names are examples. The server encodes the request as `form` unless you set `inference.credentials.exchange.encoding` to `multipart`.